Noah runs a small online shop and wants Claude to check his stock file over and over. In the Claude Desktop app he sets up a repeating prompt, ends the session for the evening, and finds the next morning that the checks stopped when he left.

He used `/loop`, and a loop ends with the session. A scheduled task keeps running, so it is the feature that fits a check meant to outlast the session.

Claude Code 2.1.359 (January 5, 2027) improved `/loop` in the Claude Desktop app to make this difference clear: when cloud scheduled tasks aren't available, Claude says that the loop ends with the session and that a scheduled task keeps running.

Noah can keep `/loop` for repeated checks during an afternoon when his session stays open, and use a scheduled task for the overnight ones.